**Q: Does the Defense.com plugin for Claude only do keyword search?**

No, keyword is just one of four filters. Defense.com Threat Analysis, the Claude marketplace plugin that connects Claude to a Defense.com portal, lets you narrow threats and security issues by risk level, source type, assignee or keyword. Three of those four line up with tool names in the plugin's list: `search_threats_by_keyword` for keywords, `get_threats_by_assignee` for the person a threat is assigned to, and `get_threats_by_source` for source type, which is where a finding came from. Risk level completes the set of filters that the marketplace listing names.